**Which Files API files survived the rollback?**

*We use the Files API on self-hosted Claude Managed Agents and just restored an older database. Is there a tool that shows what broke, or do I check every file by hand?*

There's a command for it:

```bash
cma-server files audit
```

It lists the files whose contents are gone. Run it during cleanup, if the restored deployment uses the Files API. For how to run it, follow the documentation in the new release's archive, meaning the release that you were on before the restore, even though the old release is now running.

The audit produces a list. Files API outputs written after the backup are lost in a restore, which is why you download the ones that you need while the new release is still running.